The Figma plugin for Claude Code offers four capabilities, according to its listing in the Claude plugin marketplace. Users can access design context, extract component information, retrieve design tokens, and translate designs into code. For that last capability, the listing describes the output as "production-ready code with pixel-perfect fidelity", which is the listing's own claim about the plugin.